**`switch_tab` returns an entry, Claude reads the state**

`switch_tab` returns a tab entry from your driver, as does `new_tab`. `list_tabs` gives back a list of such entries, and `close_tab` gives back nothing. These differences don't show up in what Claude reads. For all four tab members of the browser toolset (beta, Anthropic Python and TypeScript SDKs), a successful result consists of the `browser_state` block alone, which the SDK builds from your driver's state report.